On his first day, a contract tester asks Claude to show the team's releases in TestDino, but he has no idea which project identifier to give. The testdino-releases skill, from the TestDino plugin in anthropics/claude-plugins-community, handles this in the first step of its preferred flow: Claude calls the TestDino `health` tool if the `projectId` is not known.

According to TestDino's README, `health` returns the user's identity, the connector scope, and the `projectId` values that can be used in follow-up prompts. The tester can also ask for it directly with the README's prompt:

```text
Use the TestDino connector. Call health and tell me which projects I have access to.
```

The step is conditional, so it applies only when the `projectId` is missing. After it, the flow continues to `list_releases` or `get_release`.